**Better typing for streaming requests in August 2023**

Type definitions for the parameters passed to streaming requests got an improvement in the Anthropic TypeScript SDK on 2023-08-12. That change shipped in version 0.6.0 and belonged to the SDK's types, while the release's other two features, raw response object access and browser usage detection, belonged to the client. A follow-up in 0.6.1 (2023-08-23) removed a footgun with streaming params.